An engineer who wants to see what an application sent and what came back may first find data encrypted in Anthropic's format in the team's bucket. That is Sealed Safety Data, which the team can't read even in storage it owns. The Enterprise Frontier Safeguards (EFS) beta has a separate category with a readable copy of a prompt and response, and its name is Transcript.